**`POST /crm/v3/objects/{type}/merge`**

`POST /crm/v3/objects/{type}/merge` is the HubSpot CRM API endpoint that merges two records. Its request body has two fields, `primaryObjectId` and `objectIdToMerge`. The endpoint is one of the v3 object calls listed in the hubspot-api skill reference of Anthropic's claude-tag-plugins repository, where `{type}` stands for an object type such as `contacts` or `companies`.

```
POST /crm/v3/objects/{type}/merge
{"primaryObjectId","objectIdToMerge"}
```